**Q: Before Claude Code can touch my Files API uploads or agent sessions, I have to build some kind of connector for it, right?**

No custom integration code is required. Claude Code can run the `ant` CLI for you, provided the CLI is installed and authenticated. From there, you describe the job in plain language, and Claude Code runs `ant` commands, parses their structured output, and uses the results to finish your request against your Claude API resources. You might ask it to upload every PDF in `./reports` to the Files API and print the IDs that come back. Another option is having it list your recent agent sessions and summarize which ones errored. It can also pull the events for one session and tell you where the agent got stuck.